**`out BetaCompactionBlock? compaction` and the success test (Anthropic C# SDK, beta)**

`out BetaCompactionBlock? compaction` is the variable that `TryPickCompaction` fills when a block of a beta Claude response is a compaction block. Code loops over `resp.Content`, makes that call on each block, and then inspects `compaction.Content`. A null value signals that compaction failed. The inspection stops at the null test, since the content may hold secrets and is never printed.

```csharp
foreach (BetaContentBlock block in resp.Content)
{
    if (block.TryPickCompaction(out BetaCompactionBlock? compaction))
    {
        bool succeeded = compaction.Content is not null;
    }
}
```